**Q: Span kinds for Anthropic OpenTelemetry traces? Can I assume `CLIENT` always means the SDK?**

You can't, because the Claude API also emits `CLIENT` spans in one case. The kind depends on the emitter and on what the span covers.

For spans from the Anthropic SDK:
- `CLIENT` on the span for a request
- `INTERNAL` on every other span

For spans from the Claude API:
- `SERVER` on the span for a request
- `CLIENT` on an MCP client span (MCP is the Model Context Protocol)
- `INTERNAL` on every other span

A `CLIENT` span is therefore either an SDK request span or a Claude API MCP client span. The instrumentation scope tells them apart: API spans use `com.anthropic.claude-platform`, and SDK scopes start with `com.anthropic.sdk.`.